Having seen a colleague pass a token to a Python client as a plain argument, the author of a parcel-locker backend looks for the same option in Go. His service needs Claude on Amazon Bedrock to word pickup notices, and his only credential is a token.

In the Anthropic Go SDK, a Bedrock bearer token travels inside an AWS config. The `bedrock` package's `NewStaticBearerTokenProvider` wraps the string in a provider. That provider fills the `BearerAuthTokenProvider` field of an `aws.Config`, which also sets `Region`, and `bedrock.WithConfig` passes the config to the client:

```go
import (
	"github.com/anthropics/anthropic-sdk-go"
	"github.com/anthropics/anthropic-sdk-go/bedrock"
	"github.com/aws/aws-sdk-go-v2/aws"
)
// ...
	cfg := aws.Config{
		Region:                  "us-west-2",
		BearerAuthTokenProvider: bedrock.NewStaticBearerTokenProvider("your-bearer-token"),
	}
	client := anthropic.NewClient(bedrock.WithConfig(cfg))
```

Requests then use `client.Messages.New`. If the model is numbered 4.6 or lower, he pins the last major SDK version before API version `2026-10-21`.